**Q: I'm sending earth.pdf to Claude through Amazon Bedrock and I set the name to "earth.pdf", since that's what the file is called. Is that right?**

Drop the extension. In the `"document"` object, the content block that carries a PDF to Claude on Amazon Bedrock, the `"name"` field holds the filename without its extension. For a file called `earth.pdf`, the value is `"earth"`:

```python
with open("./earth.pdf", "rb") as f:
    file_bytes = f.read()

{"document": {"format": "pdf", "name": "earth", "source": {"bytes": file_bytes}}}
```

The full filename with `.pdf` appears in this Python code only where the file is opened. The `"name"` field is one of the three required fields of the document object, so keep it in, next to `"format": "pdf"` and the `"source"` that contains the file bytes.